Duplicate agents are what you avoid when each run can find the Claude API resources an earlier run created. A laptop and a CI job need a shared record to do that, so the record has to be committed next to the resource files. It appears in whichever directory you were in on the first run, which makes the repository root the place to start. That record is `claude-lock.json`, written by `ant apply` in `ant` CLI 1.30.0 or later.